**`timeout_error` and the run's lifetime**

`timeout_error` is the ending of a workflow run that has reached its lifetime in Claude Managed Agents (beta). A workflow run is one execution of a program that an agent writes to run other agents. Its lifetime defaults to 24 hours, though the agent can set a different one. That choice isn't reported: none of the session's events states the lifetime the agent picked. Time spent paused counts toward it.